Two shapes are valid for `checkout` (C#, Go: `Checkout`) on a `github_repository` resource in Claude Managed Agents (beta). `{"type": "branch", "name": "main"}` checks out a named branch, and `{"type": "commit", "sha": "..."}` checks out one commit by its SHA. Without the field, the session gets the repository's default branch. A Python resource entry that selects a branch:

```python
{
    "type": "github_repository",
    "url": "https://github.com/org/repo",
    "authorization_token": "ghp_your_github_token",
    "checkout": {"type": "branch", "name": "main"},
}
```